At an appliance maker, an engineer has turned the first specialist subagent into a tool that requires a serial number. The agent in front is still only a dispatcher, instructed never to reply to customers itself. A customer who writes in without the serial number leaves it with nothing valid to do.

Step 4 of the skill in Anthropic's single-agent-loop-kit repository anticipates this. If no fold has happened yet (a fold turns a subagent into a skill and tools in the main agent), the main agent may still be a router told never to answer the user. A required field on the tool can then force it to ask the user for something.

The skill says to allow exactly that, in one sentence of the main agent's prompt, and to say so in `change.md`, the file that records what changed in the variant.